Which models call for dropping `temperature`, `top_p`, and `top_k` from Claude API requests when the generated text must carry Anthropic's text watermark? There are six, and on each of them a non-default value for one of those sampling parameters might result in unwatermarked output. Five are Claude Haiku 4.5, Claude Sonnet 4.5, Claude Opus 4.5, Claude Sonnet 4.6, and Claude Opus 4.6. The sixth, whose model access is available on request, is Claude Opus 3.